**Four Misreadings of Claude Model Names, Corrected**

People who turn a spoken model name into a Claude API model ID tend to make the same few wrong guesses. Each one below is paired with the actual mapping.

*"The cheapest Sonnet must be an old one."* It is not. A request for the "cheapest sonnet" resolves to `claude-sonnet-5-6`, which is Claude Sonnet 5.6. The requests "newest sonnet" and "latest sonnet" land on that ID too, as does any other phrasing that picks a Sonnet by attribute.

*"Opus 5 means the latest Opus in the 5 series."* A bare major version is a model of its own. "Opus 5" is `claude-opus-5`, and "sonnet 5" is `claude-sonnet-5`. The later releases have separate IDs: `claude-opus-5-5` and `claude-sonnet-5-5` for 5.5, and `claude-opus-5-6` and `claude-sonnet-5-6` for 5.6.

*"Mythos preview still points to the preview model."* The name now resolves to `claude-mythos-5-2`, because Claude Mythos 5.2 is the successor to `claude-mythos-preview`. Only verified organizations can use Mythos 5.2. An organization without verification uses Claude Fable 5.2, `claude-fable-5-2`, in its place.

*"Every older Mythos leads to Mythos 5.2."* The two earlier versions have different successors for new work. Both Claude Mythos 5.1 (`claude-mythos-5-1`, the previous version) and Claude Mythos 5 (`claude-mythos-5`, the older version) are still served. For new work, the choice over Mythos 5.1 is `claude-mythos-5-2`, subject to the verified-organization limit. The choice over Mythos 5 is `claude-fable-5-2`.